A screenwriting assistant gained a settings switch that lets writers turn off backup models. Flipping it removed both the list of backups and the beta header, and some older conversations then stopped being accepted.

Those conversations contain a `fallback` content block. Server-side fallback, which retries a refused request on another model, inserts that block at each handover, and the block is supposed to be kept in place when the turn is sent back. The Claude API accepts it only with a `server-side-fallback` beta, and this holds even for a request that doesn't set `fallbacks`.

The switch should remove only the `fallbacks` field. Any request whose history holds a `fallback` block keeps sending the beta header `server-side-fallback-2026-07-01`. The feature is in beta on the Claude API and on Claude Models on Google Cloud (Anthropic managed).